**Should I keep the Notion plugin box ticked when adding the Claude Tag connector?**

*A colleague said the Notion connect form in Claude Tag had a box for including a plugin. I normally untick extras. And what if my form doesn't show one?*

Leave this one selected. The box includes the Notion plugin from Anthropic's plugin marketplace, which Claude needs alongside the connector so it knows how to call Notion's API. If your connect form doesn't offer the plugin, add it yourself on the Skills and plugins tab of the Claude Tag settings, at https://claude.ai/admin-settings/claude-tag?access=plugins. Either route ends with the connector and the plugin paired.